**A run missed because too many tasks were active at once**

If you or your organization had reached the limit on tasks Claude can work on at the same time, a Claude Code cloud scheduled task may miss its run. Nothing about the task has to be edited: let the next run come around, or use **Run now** at a later point. The research preview feature reports the miss as "This didn't run", followed by the run's time and the reason. Like warnings that start with "The last run", it disappears when a subsequent run starts. These notices appear under **History**.